**How much code does each required Zoom SDK callback need?**

Every pure virtual method of a Zoom Windows Meeting SDK interface has to be implemented, but not every one needs real logic. A callback the app does not use can have an empty body, one being investigated can print a log line, and an important one gets complete handling. These three levels, named minimal (empty stubs), logging (recommended for debugging) and full implementation, are the patterns set out in the Virtual Method Implementation Guide that ships with the partner-built Zoom plugin for Claude in `anthropics/knowledge-work-plugins`.